**`cleanupPeriodDays` and auto memory files in Claude Code**

`cleanupPeriodDays` sets the retention period after which Claude Code deletes old session transcripts. That retention sweep excludes the memory files in the auto memory directory, where Claude keeps the notes it writes for itself across sessions. The `MEMORY.md` index and the topic files, one per memory, remain in place until you or Claude edits or deletes them.